One Java request with no effort setting can run at two different levels, depending on which Claude model receives it. Sent to Claude Sonnet 5.6, Claude Opus 5.6 or Claude Opus 5.5, it runs at `medium`. Sent to Claude Opus 5, it runs at `high`. The cause is the per-model default of the Claude API's effort parameter, which on the three `medium` models is the control for thinking depth. Code that wants one level across all four models sets it in `OutputConfig`, for example `.outputConfig(OutputConfig.builder().effort(OutputConfig.Effort.MEDIUM).build())`.